**Triage in the Zoom plugin's Contact Center checklist**

Anthropic's knowledge-work-plugins repository on GitHub contains the Zoom plugin, a partner-built Claude plugin for planning, building and debugging Zoom integrations. One of its reference files is titled "Forum-Derived Top Questions (Contact Center)". It is a checklist of the most common recent Developer Forum asks for Zoom Contact Center integrations, and it pairs each group of asks with an answer pattern.

The checklist opens with five routing questions to ask first:

1. **Surface.** Is the integration a Contact Center app in the Zoom client, a web SDK/campaign embed, Smart Embed, or a REST API workflow?
2. **Runtime.** Does it run on web, Android or iOS, and on which exact SDK version?
3. **Auth context.** What are the app type, the scopes, the token owner and the Contact Center admin role?
4. **Resource target.** Which queue, flow or engagement IDs are involved, and is the expected channel `voice`, `video`, `chat` or callback?
5. **Failure proof.** What is the exact endpoint or event, the full response code and message, and one representative payload?

When the surface is Smart Embed, the checklist names two common complaints. In one, the login popup completes but the embed never receives the session. In the other, a local HTML test works while the hosted environment fails.

Its answer pattern for these has four parts. The allowed domain configuration should be verified as an exact match for the production origin. The use of `origin` and the assumptions about the `postMessage` contract should be validated. Hosted environments should be checked for iframe, sandbox and CSP (Content Security Policy) restrictions. The problem should also be reproduced on a minimal page holding only the embed, which isolates interference from the app layer.